The operations lead at a garden center lists three wishes for the online assistant: help a customer plan a vegetable bed, remember what a returning customer asked it to keep, and say where a delivery stands. In the anthropics/commerce-agents reference each wish is a separate shopping flow, added with the commerce-builder plugin's `/add-commerce-flow` command, and each has its own tools.

For the vegetable bed, `planning-goals` uses `search_products` and shows its output through `present_plan` and `present_guide`.

For returning customers, `memory-personalization` uses `save_memory` and `recall_memories` over a `MemoryStore`. It has no presentation tools.

For deliveries, `customer-care` uses `get_orders`, `get_order_status` and `search_policies`, and presents with `present_order_status` and `present_guide`.

Since the command adds one flow at a time, the team runs it once for each of the three names.